Asked to add automatic email replies to a travel-booking site, a developer is told, "We already bought Claude through AWS Marketplace." He signs in and finds a chat application at claude.ai rather than something his code can call.

His company procured Claude Enterprise through AWS Marketplace. That is a claude.ai plan, the Claude chat product, and it is managed at claude.ai. It is not an API platform, and its account and migration behavior differ from those of Claude Platform on AWS.

For code access with AWS Marketplace billing, the product is Claude Platform on AWS, the Claude API platform managed in the Claude Console and the AWS Console. Direct Anthropic accounts are another distinct offering. They cover the first-party Claude API and claude.ai plans, are billed by Anthropic, and are managed in the Claude Console and at claude.ai.